**Someone on my team calls 4 vCPUs / 8 GiB the "minimum spec" for self-hosted Claude Managed Agents. Our workflow runs peak at maybe ten agents. Does it apply to us?**

That sizing comes with a condition, and ten agents is far from it. The recommendation of 4 vCPUs and 8 GiB per server (plus 1 GiB with the Files API) applies when your dynamic workflow runs often approach 128 simultaneous workflow agents. With the default `scheduler.max_concurrent_turns`, 128 is the most workflow agents that one server runs at once.

Dynamic workflows are a beta feature in which an agent writes a script that starts many agents. Revisit the sizing if your runs grow toward 128, since by default one run can start 1,000 agents.